The variance-analysis skill, part of the finance plugin that Anthropic publishes in anthropics/knowledge-work-plugins, sets out four techniques for decomposing a variance into its drivers. They are price/volume decomposition, rate/mix decomposition, headcount/compensation decomposition and spend category decomposition. Each suits a different kind of figure: Price x Volume metrics, blended rates across segments, payroll and people costs, and operating expenses where price/volume is not applicable.